**What to keep when Claude's thinking is incomplete**

Code that stores only `content` from a Claude API response has nothing to continue from if a `thinking` block was still unfinished. The block was never placed in `content`, it was never signed, and sending it back is not possible. The thing to hold on to is the token, since nothing else continues the block. This behavior applies when Resumable Messages is turned on.